After an acquisition, a software vendor shares its product-planning Slack channel with the acquired team's workspace. The developer who maintains a map of what Claude can reach in each channel leaves the entry untouched, since nobody edited any access.

That entry needs another look. Claude's access comes in Claude Tag Bundles, named sets such as connectors and repositories, and sharing a channel with another workspace changes which Bundles apply in it. The map is built with the Claude Tag API (beta, Claude Enterprise only) by listing each Bundle's targets, its channel and workspace attachments, then matching `slch_` IDs to channels and `slws_` IDs to workspaces and their channels. No endpoint lists one channel's Bundles directly. The developer should flag shared channels in the map and review their access whenever a channel is shared with another workspace.